**Can the wait tool be defined mid-conversation?**

No. In the Claude Messages API, a mid-conversation tool change can bring back a withdrawn wait tool, but it can't create one. The definition lives in `tools`, so an app that plans to restore the tool for its async calls must leave that entry in place. What goes into the conversation is only a pointer by name, written inside a `tool_addition` block:

```json
"tool": { "type": "tool_reference", "name": "wait" }
```